Only a ticket triage agent should reach your MCP server, a customer says, yet their organization runs many agents in Claude Managed Agents. Matching the issuer of each workload authorization grant (beta, by request) wouldn't achieve that, because all of the organization's agents would qualify. Your authorization server has to apply the customer's policy, which may cover all agents uniformly or be limited by the `agent_id` claim or the `workspace` claim. This step is the caller check.